# Decision Guide: Which Settings Update Answers the Question?

An administrator reviewing organization changes through the Compliance API (`GET /v1/compliance/activities`) looks inside the `updates` array of `ClaudeOrganizationSettingsUpdated` activities. The table matches common questions to the `type` string to look for and the kind of data found in `previous_value` and `current_value`, each of which may be absent or null.

| Question | `type` | Values |
|---|---|---|
| Did Claude.ai chat sharing change? | `claude_ai_chat_sharing_enabled` | boolean |
| Did inviting addresses outside the organization to chats change? | `claude_ai_chat_external_sharing_enabled` | boolean |
| Did Claude.ai integration sharing change? | `claude_ai_integration_sharing_enabled` | boolean |
| Were the allowed invite domains edited? | `allowed_invite_domains` | array of strings |
| Did the enterprise account session duration change? | `account_session_duration_seconds` | number of seconds |
| Which admin request types are disabled? | `disabled_admin_request_types` | array of strings |
| Did member usage dashboard visibility change? | `member_usage_dashboard_visible` | boolean |
| Were Smart Reports turned on or off? | `smart_reports_enabled` | boolean |

Two pairs in the table are easy to confuse. External chat sharing and allowed invite domains both mention invitations, yet they are distinct settings: the first is an on/off value for Claude.ai chat sharing, and the second is the organization's list of domains.

The member usage dashboard and Smart Reports are also tracked separately. Smart Reports are reports on how the organization uses Claude. When the `smart_reports_enabled` entry has a null `previous_value`, the organization had not set it before, which left the plan default in force.

Admin requests are requests that organization members create, such as a seat upgrade, role upgrade or limit increase.